# One Stored File, Two Products: Messages API and Managed Agents

Anthropic's Files API separates storing content from using it. A developer sends a file to Anthropic's secure storage a single time and gets back a unique identifier, the `file_id`. Later Claude API requests carry that ID in place of the content, so a manual consulted in fifty requests is uploaded once. How the file is then used depends on the product.

**Messages API.** The ID goes inside a content block of type `document`, `image` or `container_upload`. A PDF, for example, is attached with a `document` block:

```json
{
  "type": "document",
  "source": {
    "type": "file",
    "file_id": "file_011CNha8iCJcU1wXNR6q4V8w"
  }
}
```

**Managed Agents.** Two routes exist. The file can be mounted in the session's sandbox, or a `user.message` event can refer to its `file_id`.

| Product | How the file is used |
| --- | --- |
| Messages API | `file_id` in a `document`, `image` or `container_upload` block |
| Managed Agents | Sandbox mount, or `file_id` in a `user.message` event |

For Messages requests, model compatibility follows the file type. Any model that supports a given type of file accepts a `file_id` for it. Every current Claude model supports images. For PDFs, and for other file types handled by the code execution tool, the list of supporting models is given with those features, so check there before pairing a model with such a file.